Old configuration files reflect who had access before the upgrade, so starting self-hosted Claude Managed Agents on them unedited can undo later security changes. A group's role or an allowed host that the new files no longer permit has to be removed from them. Credentials replaced during or after the upgrade need their new values. To close the risk of someone passing as a different person, overwrite the sign-in issuers setting, `auth.issuers`, with the value that it has now.